**Which tools does the VideoDB connector give Claude for asking about videos and producing output from them?**

The tool list on the VideoDB connector's Claude marketplace listing includes these, grouped here by what their names indicate:

- Questions: `ask_video` and `ask_collection`
- Clips: `generate_clip`, `compile_clips` and `create_highlight_clip`
- Subtitles: `add_subtitles`
- Thumbnails: `generate_thumbnail`
- Downloads: `download_stream` and `download_timeline_render`

These nine are only part of the list. The same connector also has tools such as `connect_rtstream`, `create_collection` and `create_index`, plus a set of deletion tools.